**Sixteen tools for law-firm timekeeping in Claude**

Sixteen tools, grouped here by the verb that begins each name, make up one law-firm timekeeping connector in the Claude marketplace. Four start with "get": `get_active_timer`, `get_compliance_results`, `get_time_summary`, and `get_user_info`. Another four start with "list": `list_codes`, `list_compliance_results`, `list_time_entries`, and `list_timekeepers`. Two are searches, `search_clients_matters` and `search_rules`. The remaining six are `create_time_entries`, `update_time_entry`, `delete_time_entry`, `release_time_entries`, `start_timer`, and `stop_timer`. The connector is PointOne's, for its AI-powered timekeeping and billing-compliance platform.